**My worry is a surprise bill if our teachers use Claude for Teachers heavily. Am I right that extra charges stay off unless we turn them on?**

That's correct. In Claude for Teachers for schools and districts, overage billing, meaning charges for use beyond the included limits, is turned off by default and stays off unless administrators opt in. The usage limits themselves match those of individual Claude for Teachers accounts and come at no cost. Anthropic described these terms when it opened the offering to U.S. K-12 schools and districts on August 28, 2026.